A food-truck finder on `claude-opus-5-6` has its own location function and also lets Claude read vendor menu pages. Usually menus arrive within a single response. Occasionally a response stops with `stop_reason: "tool_use"` and the menu has not been read, so the developer starts writing code to download it.

That code is unnecessary. Web fetch is a server tool: the Claude API fetches the page during the request and inserts the result into the conversation. The application neither runs the fetch nor returns a `tool_result` for it.

The early stop is the one exception in timing. When Claude calls web fetch and a client tool (one that the application executes, like the location function) in the same group of parallel tool calls, the API responds before the fetch has run. The app runs its location function and sends back the client `tool_result` blocks, and the API then performs the pending fetch.